An application built on an Anthropic SDK moves to Claude API version `2026-10-21` through a dependency upgrade. The reason is how the SDKs pick a version: each one sends whichever API version was current when its major version was released. A TypeScript app gets `2026-10-21` from `@anthropic-ai/sdk` 1.0.0, and a Java app from `com.anthropic:anthropic-java` 3.0.0, the first releases to use it. Code that calls a model numbered 4.6 or lower through Amazon Bedrock should not take this upgrade and remains on its current SDK version.